The Model deprecations page (https://platform.claude.com/docs/en/about-claude/model-deprecations) is Anthropic's record of what is being phased out of the Claude API. Two kinds of information appear there: all API deprecations, and the replacements that Anthropic recommends. The page exists because Anthropic regularly retires older Claude models as safer and more capable ones launch. Developers who call Claude through Claude Models on Google Cloud (Anthropic managed), the Claude API run by Anthropic and reached through a Google Cloud project, can use it to look up a recommended replacement for an older model.